A developer's invoice-matching agent takes too long per invoice, and she has been guessing at fixes. She needs a way to see how the seconds divide up before choosing one.

A task built on the Claude API decomposes approximately as:

**task time = calls × time to first token + output tokens ÷ output speed + everything else**

Time to first token is the wait before each response starts. Output speed is tokens per second between first and last token, and output tokens include thinking. Everything else is time outside the model, such as tool execution.

With made-up figures, 5 calls at 1 s each give 5 s, 1,000 output tokens at 50 tokens per second give 20 s, and lookups add 4 s, for 29 s. There the output term dominates, so she would look at it first. The equation is approximate, so measurement decides whether a change helped.